Days after a request was blocked, a security engineer may want to find what their own scanner decided and why. In Inference hooks (Claude Enterprise organizations only), that lookup depends on what the AI security server wrote down when it answered Anthropic. A production server should persist every verdict it returns, allow or deny, along with the identifier it attached to that verdict. The identifier is `reference_id`, and Anthropic includes it on the denial's compliance activity, which makes the later match possible.